Console sign-in setup on a self-hosted Claude Managed Agents server is a one-time job for an administrator. The console is the server's webpage for agents and sessions, and the setup has three steps:

1. Set up single sign-on, including the terminal login for developers.
2. Serve the console over HTTPS.
3. Add the console's address to the application in the identity provider.

For a trial of the console on one machine, the release includes a mock sign-in provider that can be used instead.